**Decision guide: preparing for the ML-DSA-65 signature on Access Transparency checkpoints**

Checkpoints are the signed statements of tree size and root hash served by the Access Transparency log, a beta part of Anthropic's Compliance API. Those served from February 5, 2027, carry two signatures instead of one. The existing ECDSA key `1dff5fe4` is joined by an `ml_dsa_65` key with key hash `acf4766b` and SHA-256 fingerprint `acf4766bb0f726acbfadbd97c1234eaafdc2ff8442dbc7e56f4b8ac8528d336a`. Earlier checkpoints have the ECDSA signature alone. The `log_keys` array from `GET /v1/compliance/transparency_log/keys` shows the ML-DSA-65 key once that key has begun signing.

The work required depends on how you verify.

**If you run `axt-verify`,** the log verification tool, no action is needed. Every release ships with its keys built in and never obtains one from the API. It checks the signatures made by the keys your release contains.

**If you wrote your own verifier and it lacks ML-DSA-65 support,** confirm two behaviors before February 5, 2027. First, a checkpoint with several signature lines must be accepted. Second, a key whose `algorithm` is unsupported must be skipped, and the skip has to happen before any parsing of that key's `verifier_key` string.

**If your own verifier supports ML-DSA-65,** it needs those same two behaviors, and it should also require the ML-DSA-65 signature on top of the ECDSA one. The requirement has a grace period: before February 12, 2027, accept a checkpoint that comes without it.

The two dates serve different purposes. February 5 is when the second signature starts and is the deadline for code changes. February 12 is when tolerance for a missing ML-DSA-65 signature ends in verifiers that support it.